A community radio network treats its agent upgrade as routine: swap the software and keep every key and stored login as it was. One volunteer adds that the logins for a retired scheduling tool were archived months ago, so those must be gone already.

Both assumptions need a second look when upgrading self-hosted Claude Managed Agents to 0.20.0. Earlier releases could expose secrets, so the network has to check which secrets to replace instead of carrying all of them forward. The new archive's `CHANGELOG.md` is also worth reading for security fixes that call for replacing keys.

Archiving didn't necessarily erase anything, either. The secrets in vaults or credentials that were archived before 0.20.0 can stay in the database or the secret manager. Delete those vaults and credentials, either before or after the upgrade.